**Q: Quick check before I finalize my scope list: removing a comment from a Zoom task falls under the comment write scopes, correct?**

Correct. In Zoom's classic OAuth scopes, as recorded in the Zoom plugin's reference file in Anthropic's knowledge-work-plugins repository, "Delete a task's comment" is associated with `tasks_comment:write` and `tasks_comment:write:admin`. Those same two scopes also cover "Add a comment to task". Fetching comments belongs to a different pair: `tasks_comment:read` and `tasks_comment:read:admin` are each associated with "Get a task's comments". Together, these four scopes make up the set for task comments.